# Four wrong assumptions about a Claude agent loop with async tools

Async tools on the Claude Messages API let an application reply to a slow custom tool call with a running result (`status: "running"`) and supply the outcome later. Claude Opus 4.8 and newer models support them, with no beta header of their own. These four beliefs about those models lead to faulty loops.

**"Claude pauses until the running call finishes."** It carries on. A model such as `claude-opus-5-6` can call a payment tool while the approval for that payment is still pending. When a step depends on an approval or a check, the application's code has to enforce the order. Claude's interpretation of a tool result isn't something to rely on for that.

**"With a call running, every response ends in `wait`."** The wait tool (`wait_20261101`) is for moments when Claude has nothing else to do or say. When it has a progress report or an answer for the user, it can deliver that and end its turn. A loop that exits at `end_turn` while a call is running stops too early. It should wait for the result and send it.

**"No running calls means no wait calls."** With the wait tool declared in `tools`, Claude may call `wait` in any response, including one where nothing is pending. The loop needs a handler that answers it.

**"Async results replaced `is_error`."** The older forms keep their meaning. A `tool_result` block that has neither `status` nor `is_error` is read as `status: "completed"`, and `status: "failed"` is equivalent to `is_error: true`. A single block can't use both fields.